**Our production agent's behavior changed overnight and we didn't deploy anything. It uses a custom Agent Skill through the Claude API. How?**

Check whether your requests set `version` for the Skill. When `version` is omitted, requests use the latest version. Skills uploaded through the Skills API are available to all workspace members, and a new version uploaded by anyone in the workspace immediately changes what such production agents run. A colleague's upload could explain a change with no deployment on your side.

The fix is to pin each Skill to a specific version in production. A pinned agent moves to a new version when you promote it, and promotion should follow a passing run of the full evaluation suite.